A user of Sam's chess-puzzle widget writes in: "It looks right when it opens, but if I switch Claude to dark halfway through, the board stays bright." Sam's code reads the appearance once at startup and never again.

The MCP Apps `App` class, from `@modelcontextprotocol/ext-apps`, offers two channels. `getHostContext()` returns the initial host context, which includes the theme, style variables and fonts, once `connect()` resolves. Later updates, such as the user toggling dark mode, arrive through the `hostcontextchanged` event. Sam registers the listener before connecting so that an early update isn't missed:

```ts
app.addEventListener("hostcontextchanged", (changed) => {
  if (changed.theme) applyDocumentTheme(changed.theme);
});

await app.connect();
const initial = app.getHostContext();
if (initial?.theme) applyDocumentTheme(initial.theme);
```

Updates carry only the fields that changed, so the TypeScript handler checks that a field is present before using it.